**Q: My drift analysis from Claude for Financial Advisors has no "Fee basis" line. I assume that's normal when nothing in it used the analytics platform's fee assumption?**

Yes, that is how the template is written. The drift-analysis template in the plugin's portfolio-rebalance-review skill includes "Fee basis" in its Data Note only when the report contains a read that carries the analytics platform's own advisory-fee assumption. Otherwise the line is omitted.

When it does appear, the line says two things: what the platform's assumption is, and how it differs from the net-of-fees performance reported higher in the Data Note.